**`pause_turn`, `MAX_MAIN_TURNS` and the loop's exits**

`pause_turn` as a stop reason sends the main loop of Anthropic's Python orchestration mode example (Claude API, `claude-opus-5-6`) straight into another request, since the response content has already been appended as an assistant message. The loop returns the concatenated text blocks if the stop reason is something other than `tool_use` or `max_tokens`, or if no `tool_use` block is present. `MAX_MAIN_TURNS` bounds the iterations, after which the turn returns "(hit the main loop turn limit before finishing)".

```python
self.messages.append({"role": "assistant", "content": response.content})

if response.stop_reason == "pause_turn":
    continue
calls = any(block.type == "tool_use" for block in response.content)
if response.stop_reason not in ("tool_use", "max_tokens") or not calls:
    text = "".join(
        block.text for block in response.content if block.type == "text"
    )
    return text
```